**Does Claude Fable 5.2 on its own justify its price for finding bugs? I'm weighing it against both Opus 5.5 and Fable 5.1.**

The two comparisons come out differently on Anthropic's internal defect-search benchmark. Against Claude Opus 5.5 alone at `high` effort, you pay for the gain: Claude Fable 5.2 alone, from `low` to `high`, scored 1.6 to 5.9 points higher for 1.5 to 2.4 times the cost.

Against Claude Fable 5.1 alone, Claude Fable 5.2 scored higher and cost less at each effort level:

| Effort | Score gain | Cost |
| --- | --- | --- |
| `low` | 3.6 points | 32% less |
| `medium` | 3.8 points | 37% less |
| `high` | 6.1 points | 21% less |

These figures reflect list prices at the time of measurement, so confirm them on your own tasks.